A restaurant's reservation assistant replies to diners through a custom tool that sends them a chat message. After the tool runs, the backend returns the result to the model and logs the text of the model's next response. On Claude Opus 5.6, that logging step occasionally crashes because there is nothing to read.

The reply has already gone out through the tool. When Claude Opus 5.6 answers through a tool, such as one that messages the user, its response to the tool result might have no `text` block. The Messages API request succeeds all the same, so only code that assumes the block is present fails.

The backend should check that a `text` block exists before it reads one. For the reservation assistant, that means logging the text when the block is there and skipping the step when it isn't.